Midway through building a grant-writing assistant for a community theatre, a TypeScript developer wants to attach working material to a session that already exists. By habit he reaches for `create`, and the type checker rejects it.

Things attached to a session in Claude Managed Agents (beta) are called session resources, and their verb is `add`. There is no `create` on this resource in TypeScript or Python:

```typescript
client.beta.sessions.resources.add(...)
```

In Go the equivalent is `client.Beta.Sessions.Resources.Add`, rather than the `New` used by most other resources.

After attaching, the app can call `retrieve`, `update`, `list` and `delete` on `client.beta.sessions.resources`. The set has no `archive`, so a "remove attachment" button in the theatre's interface maps to `delete`. Sessions themselves are different and offer both `delete` and `archive`.